**Which file to edit for a new MCP tunnel route**

On Docker Compose, a new route for a Claude Enterprise MCP tunnel takes two edits. Map the name to the server in `config/mcp-proxy.yaml`:

```yaml
routes:
  docs: http://docs-mcp.example.corp:8080
```

Then list the same name in `config/tunnel-client.yaml`:

```yaml
servers:
  - name: docs
```

With Helm, Argo CD, or `kubectl apply`, the route line belongs in the chart values instead, under the key `gateway.config.routes`.